`betaRefusalFallbackMiddleware` is the client-side alternative to the Claude API's server-side `fallbacks` parameter in the TypeScript SDK. The developer registers it on the client for platforms where the beta parameter, which re-runs a declined request on a fallback model, cannot be counted on. The parameter is unavailable on Amazon Bedrock, Vertex AI and Microsoft Foundry, and it is not listed for Claude Platform on AWS. The middleware is the route to use on all four.